A spreadsheet-automation vendor is moving each client to a single-tenant deployment and wants every deployment to hold a credential that can charge only that client. For a few long-standing clients, the vendor's secret store has no such credential, and the developer suspects a storage bug.

The likelier place to look is what those clients approved. In Linked billing, part of the Claude Platform OAuth beta, the per-customer credential is an OAuth access token that can bill only that customer. A customer who approved only the deprecated scope has no access token of their own, so there was nothing to store. The per-customer setup expects the customer to have approved `billing:attribution offline_access`, with **Offline access** on for the app.

The vendor should account for these clients before turning on **Disable operator-only tokenless authentication**, because after that only a customer's own access token can bill them.